A Claude Enterprise Plugin's content scan can end with no verdict, and the remedy depends on the cause. An archive the scan refused or could not process needs changed files and a new version (`scan_invalid_archive`). An unfinished scan can be retried where claude.ai offers that (`scan_did_not_finish`). When the scan could not run or its result is unreadable right now, read the version later, then retry if offered (`scan_unavailable`). The Claude Plugins API puts these values in `reason` when `status` is `errored`, so check `status` before treating them as findings. Null there indicates that a compliance configuration ruled the scan out.